To keep an MCP server's tools out of Claude's context until tool search finds them, a developer using the Claude API's MCP connector doesn't mark each tool definition with `defer_loading`. The choice depends on scope. Deferring everything that one server offers takes a single setting, placed in `default_config`. Controlling tools one at a time is done in `configs` instead. Both of these live on the server's `mcp_toolset` entry.